Five risk tools are available to Claude through a bookkeeping connector in the Claude marketplace, under the names `orla_risk_alerts`, `orla_risk_case`, `orla_risk_check`, `orla_risk_counterparties` and `orla_risk_trace`. Three further tools sit outside that group and outside the listing tools: `orla_net_worth`, `orla_split_balances` and `orla_whoami`. The connector that supplies them is Orla, which serves people and small businesses who keep their books at orla.finance.